**We'd like a pipeline to publish our Agent Skills without manual steps. Is there a programmatic route, and how far does a published Skill reach?**

Yes, use the Skills API on Claude Platform. It has endpoints for uploading Skills, versioning them and managing them, which are the operations your pipeline would call. Its distribution scope is the workspace: after an upload, the Skill is available to all members of that workspace, not only to whoever uploaded it. Plan your review gates with that in mind and run them before the upload step. One exception matters if you use Claude Models on Google Cloud (Anthropic managed): sharing works differently there, so don't assume that the same workspace-wide behavior applies.